**`max_input_tokens` and `max_tokens` in the Claude Models API**

`max_input_tokens` and `max_tokens` are two numeric fields on each model object in the Claude Models API, returned by `GET /v1/models`. `max_input_tokens` is the model's maximum input context window size, measured in tokens. `max_tokens` is the highest value that the `max_tokens` parameter may take when that model is used. Each of the two fields can be null in place of a number.